**Q: I found Anthropic's `anthropics/agent-sdk-workshop` repo. Is the first module a pile of separate example agents I have to work through?**

No. The guided demo in `01-guided-demo` is built around a single Python agent doing a single job: preparing a company briefing. You run it four times. The first run has every switch off, and before each later run you flip one switch, so the agent gains one capability at a time: tools, then sub-agents, then memory. Because the agent and the task stay the same, you can compare the output from run to run and watch the briefing get progressively better. After all four stages, the workshop continues in the `02-breakouts/` directory.